**Q: We're on a modest server and I worry about bots hammering it. Does Anthropic do anything to keep its crawling gentle?**

One of Anthropic's principles for gathering web data is that crawling should not be intrusive or disruptive. It aims for minimal disruption in two ways. It is thoughtful about how quickly it crawls the same domains, and it respects Crawl-delay where appropriate.

Crawl-delay is a non-standard extension to robots.txt that Anthropic supports for limiting crawling activity, so you have a setting of your own to use. For ClaudeBot, Anthropic's robot that collects potential training content, an entry could read:

```
User-agent: ClaudeBot
Crawl-delay: 1
```

Should you believe the bots are malfunctioning, you can email Anthropic from an address that includes your domain.